**Changing settings from a Cowork project's chat**

The project's chat accepts requests to change two settings of a Cowork project: its instructions, and the model that new threads start with. Open threads that follow that model switch too. Unless Auto mode is on, Claude shows you each change and saves it once you allow it. This works if your organization deploys Claude Desktop with its own model provider and has turned on the project coordinator.